**Ruby client: is the option `credentials` or something else?**

*I copied the idea from a Python snippet that passes `credentials`. Our app is Ruby, and a sibling service is PHP. Both call Claude Models on Google Cloud (Anthropic managed).*

Ruby spells it `google_credentials` and PHP `googleCredentials`. Each takes a Google credentials object when you create the client. The names across SDKs are:

| SDK | Option |
| --- | --- |
| Python | `credentials` |
| TypeScript | `googleAuth` |
| PHP | `googleCredentials` |
| Ruby | `google_credentials` |
| Java | `.googleCredentials()` |
| C# | `GoogleCloudClientOptions.GoogleCredential` |
| Rust | `.auth(credentials)` |

Go has no such option. The object is second in the lookup order: the client uses it only when you haven't passed a token provider, and it outranks Application Default Credentials, Google's standard credential lookup.